**Will existing installs keep running until their next restart if we revoke a tunnel CA?**

*I assumed our Claude Enterprise MCP tunnel proxies only check the certificate authority at startup, so revoking at lunchtime would be harmless.*

That assumption will cause an outage. Revoking a certificate authority (CA) hits right away: requests fail immediately on every install of the tunnel that still uses that CA. They stay broken until one of two things happens. Either an Owner (Owner or Primary Owner role) adds the CA again, or you replace the CA.

The first route has a hard limit. If the CA's private key could be exposed, never add that CA again. In that situation, replacement is the only way to get requests working.